**Q: One of my MCP servers ships a widget for its tool through MCP Apps. How does my TypeScript Agent SDK app get hold of it to display it?**

Use `readMcpResource(serverName, uri)` on the `Query` object. It reads one MCP Apps `ui://` resource from a connected MCP server so that your application can render the tool's widget, and it resolves with an `SDKControlMcpReadResourceResponse`.

```typescript
// uri is the widget's ui:// resource address
const resource = await q.readMcpResource("weather", uri);
```

Two conditions apply. The method is in alpha, and it requires TypeScript Agent SDK v0.3.280 or later. Each call reads a single resource from the server you name.